`"requires_action"`, as the `stop_reason.type` of a `session.status_idle` event, marks a Claude Managed Agents (beta) session whose turn is not finished. The TypeScript reference custom tool loop sets its `done` flag only for other stop reasons, and in that case it empties `calls`, its map of pending tool calls. Three event types set the flag back to false.

```typescript
case "session.status_idle":
  done = event.stop_reason.type !== "requires_action";
  if (done) calls.clear();
  break;
case "session.status_running":
case "user.message":
case "user.define_outcome":
  done = false;
  break;
```